The Claude Console can be used together with a cloud platform, but doing so doesn't extend the API credits from a Claude Max, Ultra, or Team plan to that platform. Those credits can only be used on the Claude Platform. Every cloud platform is listed as not covered, regardless of whether the Console is involved in how the developer works with it.